The attorney supervising a busy tenants' clinic has more clients than his students can draft for, and several deadlines fall in the same week. For now, getting documents done matters more to him than having students write every word.

The legal-clinic plugin in the anthropics/claude-for-legal repository offers the "assist" pedagogy posture for this. A pedagogy posture sets how much the skills do versus the student, and the supervising attorney chooses it by running `/legal-clinic:build-guide`. Under assist, the skill produces the work product, and students review it and learn by editing.

The `build-guide` skill states the trade-off: assist is "Fastest, least pedagogical." It calls the posture good for high-volume clinics or when deadlines are tight. To make it the default for his practice area, his guide would contain:

```
pedagogy_posture_default: assist
```

The other two postures, guide and teach, leave more of the work to students.